A steadier period is the right moment to prepare for harder ones, because a plan written then is ready when it is needed. People with past suicidal or self-harm thoughts benefit in particular, though anyone can get something from it, and in difficult moments it can bring some relief and a greater sense of control. This is the safety plan that Claude may show among its crisis support resources. During an actual crisis, a helpline or, in immediate danger, emergency services should be contacted.